**Swapping the model string to `claude-opus-5-6` is the whole job, right? Our calls pass through a gateway, if that matters.**

It matters, and the string alone isn't enough. Requests that work on your current model can return a 400 error on Claude Opus 5.6 if only the ID changes.

Whichever model your Messages API code uses today, begin by confirming that your platform offers Claude Opus 5.6. Next, update the model ID, along with every SDK, framework, or gateway that has to recognize it. Your gateway may be one of them.

One more condition applies to two groups. If you have zero data retention (ZDR), or if you reach Claude through a cloud platform, you must meet the data retention requirement for Claude Opus 5.6.